A gym chain's booking assistant reaches two remote services, one for class schedules and one for memberships. Its developer wants a weekly count of calls per service and has been guessing from the wording of the replies.

No guessing is needed with the MCP connector (beta), which links the Messages API to remote Model Context Protocol (MCP) servers. Whenever Claude calls an MCP tool, the response includes an `mcp_tool_use` block:

```json
{
  "type": "mcp_tool_use",
  "id": "mcptoolu_014Q35RayjACSWkSj4X2yov1",
  "name": "echo",
  "server_name": "example-mcp",
  "input": { "param1": "value1", "param2": "value2" }
}
```

The block carries four fields besides its type. `id` identifies the call, `name` is the tool, `server_name` is the MCP server that owns it, and `input` is an object holding the arguments. Grouping these blocks by `server_name` produces the weekly count, and grouping by `name` breaks it down per tool.